Whoever is typing is often someone other than the person whose name should appear on a quote release or a supplier award. A name read from the session account or the operating-system user could therefore put the wrong person on the record. That mismatch is the reason the Claude for Manufacturing plugin gives for having Claude ask for an approver's name and never infer it, a rule kept in the plugin's `shared/replies.md` file and applied by every skill.